Following an update, Sofia opens VS Code and can't find the banner that used to tell her a session was reachable remotely. She is a front-end developer who likes to continue her work in a browser, and she wonders whether the feature was removed.

It had moved. Claude Code 2.1.251 (August 28, 2026) changed the Remote Control banner in VS Code to a footer pill. The pill was shown while Remote Control is on or has failed, so its absence suggests that Remote Control is off. It opens the session on claude.ai/code.

To turn Remote Control on or off, Sofia runs this command:

```
/remote-control
```

Once it is on, she looks in the footer rather than for a banner, and uses the pill to open her session on claude.ai/code.